`/status` in Claude Code was changed in version 2.1.221 to show the session kind. A session is reported either as `interactive` or as a background job. A background job is shown with one of two labels, `attached` or `unattended`, so three values can appear in all.